Stable on seven platforms: that is the availability of extended thinking, the Claude setting that fixes a thinking budget with `budget_tokens`. Besides the Claude API, the list is Microsoft Foundry, Claude Platform on AWS, Amazon Bedrock, Amazon Bedrock (bedrock-runtime), Claude Models on Google Cloud (Anthropic managed) and Claude Models on Google Cloud (Google managed). The stable status sits alongside deprecation, since extended thinking is a deprecated setting for earlier models, meant for cases where adaptive thinking isn't available.